`zoomSdk.authorize(options)` and `zoomSdk.promptAuthorize()` are the Authorization APIs of the Zoom Apps SDK (`@zoom/appssdk`). The first takes a `codeChallenge` and a `state` and triggers In-Client OAuth, an authorization flow that involves no browser redirect. The `onAuthorized` event then fires with `{ code, state }`. The second takes no arguments and prompts guest or authenticated users to authorize.

```javascript
await zoomSdk.authorize({ codeChallenge: '...', state: '...' });
// onAuthorized event fires with { code, state }

await zoomSdk.promptAuthorize();
```